# Worked example: planning connectors and plugins for Claude Desktop v1.25927.0

An administrator supports two groups. Engineering uses a third-party (3P) deployment of Claude Desktop, and the sales team uses a standard deployment. Both are on v1.25927.0, released 2026-08-04. Managed connectors are configured in `managedMcpServers`.

**Engineering needs GitHub.** The team's code is on GitHub Enterprise Server, and Claude only needs to read it. The release added a built-in GitHub connector for 3P deployments, so the administrator plans this entry:

| Item | Plan |
|---|---|
| `server` | `github` |
| OAuth app client ID | The company's own GitHub OAuth app, with the device flow enabled |
| `host` | The GitHub Enterprise Server instance |
| `toolsets` | The toolsets that should load |
| `readOnly` | Used so that only read tools are offered |

The Setup window offers another way to configure the same connector.

**Another engineering connector was blocked by Conditional Access.** Its policy requires a managed device. The release added `managedMcpServers[].oauth.authFlow`, which lets a managed connector sign in through the operating system's Microsoft Entra account broker on Windows and macOS. The administrator notes that devices lacking a broker continue with browser sign-in.

**Sales needs Microsoft 365.** v1.25927.0 extended support for `managedMcpServers` and `microsoftAuthBroker` to standard deployments. The administrator adds the built-in Microsoft 365 connector to `managedMcpServers` through MDM (device management), because it remains off until configured.

**Engineering's plugins use an older key.** The profile contains `organizationPluginsUrl`, which this release deprecated and dropped from the configuration reference while still honoring it. The administrator schedules a move to `allowedPluginMarketplaces`, the better way to configure organization plugins.